ORTEX, the plugin that brings short-interest and other stock data into Claude, holds the Verified developer tier in the Claude marketplace. The marketplace explains the label this way: "Verified plugins come from developers whose identity Anthropic has verified." For this plugin the developer named on the listing is ORTEX, the company whose proprietary stock and financial data the plugin provides.